**Self-check: five true-or-false items on the PDF Agent Skill**

Each statement concerns a Claude Messages API request to `claude-opus-5-6` made with the Python SDK, using Agent Skills, which are specialized capabilities such as document creation.

**1. The prompt "Generate a PDF invoice template" needs only the code execution tool and this container setting to use the PDF Skill:**

```python
container={"skills": [{"type": "anthropic", "skill_id": "pdf", "version": "latest"}]}
```

True. Listing `pdf` and enabling code execution is the setup for generating a PDF.

**2. Skills run only on `code_execution_20260521`.**
False. Other versions, `code_execution_20250825` among them, also work, since any current version of the tool is sufficient. Take the `type` for your version from the code execution tool page.

**3. The prompt must tell Claude to open the Skill's instructions.**
False. `claude-opus-5-6` pairs the task with the relevant Skill on its own, loads the complete instructions, and executes the Skill's code. This is level two of progressive disclosure, where level one is discovering Skills from their names and descriptions.

**4. The finished PDF is already on your computer when the call returns.**
False. The file is saved in the code execution container. The response gives you a file reference with a file ID, and you use that ID with the Files API to fetch the file.

**5. Two calls move the file to disk once the ID is known.**
True. After confirming that an ID was found, download and then write:

```python
if file_id:
    file_content = client.files.download(file_id=file_id)
    file_content.write_to_file(output_path)
```

Here `file_id` is the ID extracted from the response, and `output_path` is the destination.